**`TaskCreate` in the Python Agent SDK**

`TaskCreate` adds a task and returns it with an assigned ID. In the Claude Agent SDK for Python, its input and output have these shapes:

```python
# Input
{
    "subject": str,  # Short task title
    "description": str,  # Detailed task body
    "activeForm": str | None,  # Present-tense label shown while in progress
    "metadata": dict | None,  # Arbitrary caller metadata
}

# Output
{
    "task": {
        "id": str,
        "subject": str,
        "description": str | None,  # Optional; the description Claude Code saved
    },
}
```

Since Claude Code v2.1.268, the tool is on by default only with Claude Opus 4.7, Claude Sonnet 4.6, Claude Haiku 4.5 and earlier models. Any other model needs an opt-in.